The **Test connection** result in Inference hooks shows the verdict that your AI security server sent back. That server is the HTTPS service Anthropic calls for allow or deny decisions in a Claude Enterprise organization, the only kind of organization with this feature. An administrator first sets the server's public `https://` URL as the endpoint and then runs the test. A server that answers every request with `{"action": "allow"}` produces a result reporting the allow verdict.